Just three things are allowed above the summary in a household's estate brief: the title, a prepared-on or confidentiality line, and the standing not-legal-advice note. The note sits immediately over the summary because it frames everything beneath it, and every content section comes later. The summary itself describes the overall estate-funding picture in two or three sentences of plain English and admits when a source never responded. These are the Executive Summary rules of the estate-and-tax-brief skill in Anthropic's Claude for Financial Advisors plugin.